A hardware distributor's Claude organization already encrypts with a key that the company manages itself. Its admin tool for Claude in Slack shows a confusing mix of failures, including a refused read with no code attached.

Organizations that use a customer-managed encryption key (CMEK) have their own set of responses in the Claude Tag API, which is in beta for Claude Enterprise organizations only. Adding to a Bundle (the holder of repositories, plugins, credentials, and domain entries) returns one of three errors:

* `403` `compliance_configuration_restricted`
* `400` `cmek_operation_unsupported`
* `400` `cmek_not_ruled_out`

A request that only removes can return `403`. Reads are outside the restriction checks, yet a CMEK organization can get a `403` with no `error_code` on any request. The tool's error handler should cover all three codes and cope with a missing `error_code`. The Anthropic account team can confirm which changes are possible.